With ten minutes before a meeting, the admin at a campsite booking company wants to start connecting a Claude agent to the pitch-availability MCP server on the office network.

Creating an MCP tunnel (research preview on Claude Platform) is the first move, done in the Claude Console:

1. Open `platform.claude.com/workspaces/default/resources/mcp-tunnels`.
2. Select the workspace in the sidebar's workspace picker.
3. Click **New tunnel** and enter a name, which is required.
4. Optionally turn on **Set up programmatic access**.
5. Click **Create tunnel**. The Console provisions the tunnel and opens its detail page.

He should not announce a working connection at the meeting. Creation establishes no connectivity. That arrives once the tunnel stack running in the company's network dials in with the tunnel token and a CA certificate is registered.